**Adding a cluster to an MCP tunnel with Helm (Claude Enterprise)**

Adding a cluster deploys the Helm chart as another install of an existing Claude Enterprise MCP tunnel. It takes three steps. First, meet the Helm prerequisites, including the new cluster's IP allowlist entry and outbound connections. Second, choose `gateway.replicaCount` for each cluster, keeping all installs to at most three tunnel clients. Third, from a new directory, follow the Helm setup from start to end with the chosen count.